**Q: I'd have guessed the price is the part of a proposal that matters most. Does the proposal-builder skill in Anthropic's Small Business plugin agree?**

It points elsewhere. The skill calls "What's not included" the most valuable section in the document, because scope disputes are where service businesses lose money, and they begin with what nobody wrote down. It should list anything a reasonable customer might assume is covered. The skill's sample reads:

```
Not included:
  - Ductwork replacement or modification beyond reconnection
  - Electrical service upgrades, if required by inspection
  - Roof repair or patching beyond the curb penetrations
  - Crane or lift, if roof access proves inadequate (see assumptions)
  - After-hours or weekend labor
```

Each line, the skill says, is "a conversation that happens now instead of an argument later."